A developer plans to have a second AI watch over a chatbot's conversations, and he wants to know what has to be true for that arrangement to work. Anthropic's case study on Wondr Health names two conditions from the design of Wonda, Wondr's AI coach, whose plan called for a parallel safety agent monitoring every conversation turn. The primary model has to stay on-task, and the safety model has to have clear signal. According to the case study, Claude's instruction-following provided both. In Wonda, the primary role of coaching reasoning went to Claude Opus 4.5, while Claude Sonnet was used in the safety subagent to detect escalation scenarios, with both running through Amazon Bedrock.